**What a listed RBAC Group shows**

An identifier, a name, a list of role IDs, two timestamps, a source type and an object type describe the group shown in the example 200 response for listing a Claude Enterprise tenant's RBAC Groups. Their JSON keys are `id`, `name`, `role_ids`, `created_at`, `updated_at`, `source_type` and `type`. The object sits inside the `data` array returned by the Claude API's List RBAC Groups endpoint, `GET /v1/organizations/rbac_groups`. Use of the RBAC Groups API requires a Claude Enterprise organization.